**What can the research agent in the Claude Cookbook context engineering example actually do before any context management is added?**

The agent in that Python example (March 20, 2026) has three base custom tools. `search_files` takes a `query`, searches document filenames and contents for the keyword, and returns matching paths with a short excerpt. `read_file` takes a `path` and returns the full content of that document. `record_finding` takes a freeform `finding` and holds it for the current session only. With these tools, the agent compares model organisms for aging research across eight review documents of roughly 40K tokens each. Its loop, `run_research_session`, can run with or without any context-management configuration, because `context_management`, `betas` and `memory_handler` are optional arguments that default to `None`. The same agent therefore serves for the baseline run and for the compaction, clearing and memory runs.